# Worked example: an in-house department maps its systems to Claude for Legal

Suppose a company's legal department handles vendor contracts, acquisitions, product launches and a handful of disputes, and wants to use Anthropic's Claude for Legal plugins. It matches each system to a connector, an MCP server that wires Claude to data.

**Research comes first.** The README says to connect a research tool before anything else. Every plugin ships with research connectors already configured (CourtListener, Trellis, Descrybe, Solve Intelligence and others, depending on practice area), so the department authorizes them once. After that, the README says, Claude pulls from authoritative sources and checks citations against current databases instead of relying on training knowledge.

**Contracts.** For `commercial-legal`, Ironclad exposes the contract register, renewal dates and clauses, while DocuSign / DocuSign CLM exposes envelope status, executed contracts and CLM metadata. Each needs the department's subscription.

**Documents and deals.** Two subscription connectors serve both `commercial-legal` and `corporate-legal`. iManage reads matter workspaces and document versions from the document management system, and Definely supports in-document drafting and defined-terms checks. Deal files held in Box are reached through `corporate-legal`, which reads VDRs (virtual data rooms) and matter rooms from the company's own tenant.

**Launches.** If the product teams track releases in Jira, `product-legal` connects to the company's workspace through the Atlassian (Jira) connector for launch and issue tracking. Linear would serve the same purpose, and Asana would cover launch and project tracking.

**Disputes.** The department uses the in-house/portfolio surface of `litigation-legal`: matter intake, portfolio status, legal holds, outside counsel status and demands. The plugin's other surface, for firm and solo lawyers, holds chronology building, patent and civil claim charts, deposition prep, privilege log review and brief drafting.